**If I block a connector, what happens to the members already waiting on it?**

*Several people in our Claude Enterprise org have asked for the same directory connector. I assumed I'd need to deny them first and then block it. Is that right?*

One call does both. When the Set Connector Request Block endpoint (`POST /v1/organizations/connector_request_blocks/{directory_connector_id}`) blocks a directory connector, every member waiting on it is denied, the same way the Deny Connector Request endpoint denies them. From then on, members can no longer ask for that connector. The Connector Request's `status` doesn't matter either, since the block is set whatever that value is. This endpoint is part of the beta Connectors API in the Claude API, which is available to Claude Enterprise organizations only.